Routing rules in Claude for Government determine which organization a user joins. An organization is a workspace within the agency's tenant that holds users, seats, spend caps and product settings. Tenant administrators set these rules on the Identity and access page. The tenant's Organizations page lists organizations and lets an administrator add them, but it has no control over where a user is placed.